# Keyboard Reference: Interactive Controls Added in Claude Code 0.2

This reference sorts the interactive controls of spring 2025 by the moment in a session when a person would have reached for them. Each entry describes what the named version announced.

**While composing a prompt**

- Tab auto-completed file and folder names from version 0.2.47 (April 2, 2025).
- An @-mention added a file directly to context from version 0.2.75 (April 21, 2025), which also accepted image files dragged or pasted into the prompt. Outside the prompt, that release added `claude --mcp-config <path-to-file>` for running one-off MCP (Model Context Protocol) servers.

**While Claude was working**

- Enter queued up additional messages as of 0.2.75.
- Version 0.2.108 (May 13, 2025) went further than queuing: messages sent while Claude worked could steer it in real time.
- Shift + Tab toggled auto-accept for file edits, starting with 0.2.47.
- One press of ESC immediately interrupted Claude in Auto-accept mode as of 0.2.70 (April 17, 2025).

**While reading results or moving through menus**

- ctrl+r showed the full output of long tool results from version 0.2.54 (April 2, 2025).
- Menus responded to vim-style j/k keys or the bash/emacs shortcuts Ctrl+n/p from version 0.2.61 (April 2, 2025).

**Related slash commands**

- `/config` toggled automatic conversation compaction, the 0.2.47 feature announced as allowing infinite conversation length.
- `/status` became the home of system and account status in version 0.2.105 (May 8, 2025).

The pairing of Shift + Tab and ESC covered both directions of auto-accept work: the first switched automatic acceptance of edits on or off, and the second stopped Claude at once while that mode was active.